**How to browse a Claude Managed Agents memory store over HTTP**

A memory store holds memories: text documents, each up to 100KB, placed at a `path` and identified by a `mem_...` ID. These steps go from finding a store to reading one document. The endpoints are in beta.

1. **Set the headers.** Send `anthropic-version`, your API key, and `anthropic-beta: agent-memory-2026-07-22`. Leave out `managed-agents-2026-04-01`, because a memory store request with both beta values gets a 400. The SDKs choose the header for you, for example on `client.beta.memory_stores.*` calls in Python.

2. **Find the store.** `GET /v1/memory_stores` (ListMemoryStores) lists stores and accepts `include_archived`, `created_at_gte` and `created_at_lte`. If no suitable store exists, `POST /v1/memory_stores` makes one from `name`, `description` and `metadata`.

3. **List the contents.** ListMemories can be filtered with `path_prefix` and `depth`. Each returned item is either a `Memory` or a `MemoryPrefix`, so your code must handle both types.

```
GET /v1/memory_stores/{memory_store_id}/memories
x-api-key: <key>
anthropic-version: 2026-10-21
anthropic-beta: agent-memory-2026-07-22
```

4. **Decide whether the list should carry text.** The `view` parameter takes `"basic"` or `"full"` and determines whether `content` is filled in. Set it explicitly according to whether you need the document bodies.

5. **Read a single memory.** Call GetMemory with an ID from the listing:

```
GET /v1/memory_stores/{memory_store_id}/memories/{memory_id}
```

GetMemory uses `view="full"` unless told otherwise, so the content comes back without any extra parameter.